`canceling` is the processing status shown by the `MessageBatch` that `client.messages().batches().cancel(...)` returns in the Claude Java SDK. A `MessageBatch` represents a group of Messages API requests run asynchronously by the Batches API, and its `processingStatus()` method reports the state of that group. Printing the status of the object that comes back from the cancel call gives this value:

```java
MessageBatch canceled = client.messages().batches().cancel(batch.id());
System.out.println(canceled.processingStatus()); // canceling
```